A data engineer at a market research company maintains Perl scripts that clean survey files. The analysts downstream want the work to connect with their data science tools, and he fears a rewrite will lose rules built up over years.

Language migration, moving code from one programming language to another, is the use case that fits. According to Anthropic's Code Modernization Playbook, agentic coding tools let organizations carry out complex language migrations that preserve business logic while gaining modern language benefits. It gives three examples, each with its own payoff:

- Banks migrate transaction processing systems from C to Java, enabling cloud deployment.
- VB6 applications become C#/.NET implementations that support web interfaces.
- Data processing pipelines move from Perl scripts to Python frameworks that integrate with modern data science tools.

The third example matches his pipeline: Python is the target, and the cleaning rules are the business logic to preserve.